# Handover Note: What Changed for Our Admin Tooling on August 26, 2026

You are inheriting two jobs, and one day's Claude Platform releases touched both.

**Job one: workspace provisioning (Ruby).** It creates workspaces and adds members through the Admin API, which manages the organization itself. I ported it to `client.beta.organization` once that namespace arrived in the Ruby SDK on August 26, 2026. Python, TypeScript, C#, Go, Java, and PHP received it too, and the `ant` CLI gained the Admin API for one-off commands.

Beyond workspaces and their members, the surface reached organization info, members, invites, API keys, rate limits, service accounts, workload identity federation issuers and rules, and customer-managed encryption keys. We authenticate with an Admin API key in `ANTHROPIC_API_KEY`. The alternative was an `org:admin` OAuth token in `ANTHROPIC_AUTH_TOKEN`.

Leave the monthly cost report in its shell script. Usage and cost reports remained curl-only in that release, along with the Claude Enterprise user-management and analytics endpoints.

**Job two: transcript export.** It pulls session transcripts from the Compliance API for our Claude Enterprise organization. As of the same date, the session endpoints were out of beta for Cowork and Claude Code sessions.

The local session endpoints, which cover sessions on users' machines, also started returning two more kinds of transcript. Claude Science sessions carried the `product_surface` value `claude_science`. Claude for Microsoft 365 sessions in Excel, PowerPoint, Word, and Outlook carried values that begin with `office_agents`. These two additions were in beta for Claude Enterprise organizations, unlike the Cowork and Claude Code portion. No new credential was involved: the existing Compliance Access Key and the `read:compliance_user_data` scope applied. The export's summary table does not label those surfaces yet, and that task is yours.